# A pairing session on a Java tutoring app

Two developers are working on a tutor built on Claude Sonnet 5.6 with the Java SDK (3.2.0 or later). It uses the helper for message threads, the beta Messages API feature that stores a conversation briefly on the server.

**Ines:** I build the helper with `client.beta().messages().thread(ThreadCreateParams.builder()...build())` and send turns with `thread.send("...")`. After lesson one I want a stricter system prompt, but the helper won't accept that turn.

**Tomas:** That is expected. Once the thread has a response, any turn that alters `system` or `tools` is refused. You can start a new thread from the helper's `params`, or `fork` it and `update` the fork before the fork's first turn.

**Ines:** A fork sounds lighter.

**Tomas:** It isn't. Each route sends the whole conversation in a fresh create request. The difference is thinking content. A fork keeps the `thinking` and `redacted_thinking` blocks, while `params` lets you remove them from `messages` first.

**Ines:** Why remove them?

**Tomas:** On Claude Sonnet 5.6 a changed `system` or `tools` makes those blocks invalid, so the create request can fail with a 400. The same holds for Claude Fable 5.2, Claude Mythos 5.2, Claude Fable 5.1, Claude Mythos 5.1, Claude Opus 5.6, Claude Opus 5.5, Claude Sonnet 5.5 and Claude Haiku 5.5. Strip all of them and the 400 is avoided, though the model then answers without its earlier reasoning.

**Ines:** Our Go port will hit this too?

**Tomas:** Yes. Go (v2.2.0 or later) spells the calls `client.Beta.Messages.NewThread(anthropic.BetaMessageThreadCreateParams{...})` and `thread.Send(ctx, anthropic.BetaMessageThreadSendParams{...})`, and the rules match.